Elena logs the end of each Claude Code turn to see where her time goes. The log has gaps: nothing appears when she cuts Claude off mid-answer, and nothing on the turns that died with an API error.

Her logger is a `Stop` hook, and `Stop` fires whenever Claude finishes responding. It doesn't fire on user interrupts, which have their own event, `Interrupt`. API errors fire `StopFailure` instead of `Stop`.

To cover all three endings, she registers the logger under each event name, as sibling keys inside the single `hooks` object of her settings file:

```json
{
  "hooks": {
    "Stop": [{ "hooks": [{ "type": "command", "command": "~/log-turn.sh" }] }],
    "Interrupt": [{ "hooks": [{ "type": "command", "command": "~/log-turn.sh" }] }],
    "StopFailure": [{ "hooks": [{ "type": "command", "command": "~/log-turn.sh" }] }]
  }
}
```